**I have yesterday's checkpoint and one new event. What can I prove with each?**

Each one pairs with a different proof from the Access Transparency transparency log (beta). A checkpoint is the signed statement of the log's origin, size, and root hash.

For the new event, use an inclusion proof. It shows that this specific event is present at its position under a checkpoint covering that position.

For yesterday's checkpoint, use a consistency proof. It shows that a later checkpoint is an append-only extension of the earlier one you saved, so nothing was removed or changed between the two.

The first concerns a single event, and the second concerns the history you have already observed. A consistency proof needs that earlier checkpoint, so keep it somewhere durable.